To have your data encrypted with a key from your own key management service rather than the Anthropic-managed key that applies otherwise, you attach that key to the workspace. Consider the step carefully, since it is permanent and some features turn off as a result. If the workspace is already handling traffic, schedule your checks for up to a day later, when the key will have taken effect. Anthropic calls this a customer-managed key, or CMEK.